`inputResponses` and `requestState` mark a request in the Model Context Protocol (MCP) as a retry through the multi round-trip requests mechanism. Under specification version 2026-07-28, a result returned to a request carrying either field MUST NOT be cached. The reason is that such a result depends on inputs that are not part of the cache key, which consists of the request method and the parameters that affect the result.